**Which Claude plan and which role do I need to set up Inference hooks? I built the server, so can I wire it up myself?**

Only if you are an Owner or the Primary owner. Inference hooks, the feature that sends governed prompts to your organization's AI security server for an allow or deny verdict, have two access requirements:

- **Plan:** they are available only to Claude Enterprise organizations.
- **Permission:** configuring them requires `organization:manage` in claude.ai, and only the Owner and Primary owner roles hold that permission.

Building the server doesn't grant you the permission. If your role is anything else, ask an Owner or the Primary owner of your Claude Enterprise organization to do the configuration in claude.ai.